**`getWebhookLogs`**

`getWebhookLogs` is the Zoom Video SDK API operation that gets webhook logs, using GET on the base URL `https://api.zoom.us/v2`:

```
GET /videosdk/report/webhook_logs
```

Among the five operations under the Video SDK Reports tag, as listed in the partner-built Zoom plugin's `video-sdk-api.md` (anthropics/knowledge-work-plugins), it alone has an ID that does not start with `vsdkReport`. The other four are `vsdkReportCloudRecording`, `vsdkReportDaily`, `vsdkReportOperationLogs` and `vsdkReportTelephone`.